**Q: My team found `anthropics/claude-tag-wif-gateway-sample` on GitHub. Since it's in Anthropic's org, we can treat it as a supported gateway and send fixes upstream, right?**

No on both counts. The repository, titled "Claude Tag Custom Gateway — Sample Implementation", is sample code. Its README says it is not maintained, does not accept contributions and is not a supported product. What it offers is a reference implementation of the gateway connection that the Claude Tag documentation describes under Federated cloud access, on the page "Connect a gateway". The intended use is to read the code, adapt it to your environment, and review it against your own security requirements before any production use.